**`group_by[]=rbac_group_id` and overlapping rows**

`group_by[]=rbac_group_id` attributes cost to RBAC groups (teams) in `GET /v1/organizations/analytics/user_cost_report`, the legacy per-user cost report for Claude Enterprise. It follows any-membership semantics: a user in several groups contributes their full usage to each group's row. Named-group rows therefore overlap, and their sum can exceed the organization total. A null `rbac_group_id` marks the single unassigned row, for users in no group on that UTC day. For the true total, run the same query without `group_by[]`:

```bash
curl -G https://api.anthropic.com/v1/organizations/analytics/user_cost_report \
    -H 'anthropic-version: 2026-10-21' \
    -H "Authorization: Bearer $ANTHROPIC_API_KEY" \
    -d 'starting_at=2026-09-01T00:00:00Z'
```